**`evaluated_permission`: what each outcome lets the client do**

`evaluated_permission` sits on the `agent.custom_tool_use` event in Claude Managed Agents and governs whether your application executes a custom tool.

| Outcome | Client action |
|---|---|
| `allow` | Run the tool and send `user.custom_tool_result`. |
| `ask` | Send `user.tool_confirmation`; run the tool only if you approved. |
| Denied | Do not run it, and send no result. |

Only the first case and an approved `ask` lead to execution.